Eleven quoted model names are scattered across a Java service that writes neighborhood news digests. The editor suggests nothing while a developer types them, and the team worries that nobody will notice when one of those names is on its way out.

Typed constants in the Anthropic Java SDK address both complaints. A constant such as `Model.CLAUDE_OPUS_5` gets auto-complete and deprecation warnings, which is why it is preferred over `Model.of(...)` or a builder's `String` overload:

```java
MessageCreateParams params = MessageCreateParams.builder()
    .model(Model.CLAUDE_OPUS_5)
    .maxTokens(1024L)
    .addUserMessage("Summarize tonight's council meeting")
    .build();
```

The string forms still have a purpose. `of(...)` and the `String` overloads exist primarily to set a field to an undocumented or not yet supported value while waiting for an SDK release that includes it. The digest team can swap every name that has a constant and keep strings only for values its SDK version lacks.